**Where to find gene counts and TPM values after an RNA-seq run**

Gene counts from an RNA-seq analysis are in `results/star_salmon/salmon.merged.gene_counts.tsv`, and TPM (transcripts per million) values are in `results/star_salmon/salmon.merged.gene_tpm.tsv`. These paths apply to the nf-core rnaseq pipeline run with `--outdir results`. The nextflow-development skill, part of the bio-research plugin in Anthropic's knowledge-work-plugins repository, names them as the pipeline's key outputs in its Step 6 (Verify Outputs).